Planting 130 known defects in real code gives an evaluation a fixed answer key, so results can be graded deterministically. Anthropic did this across 14 public Python package sources. The resulting corpus holds about 22 million tokens in 201 parts, which is more than a single context window can take in. Ten runs per configuration on Claude Managed Agents supplied two numbers for comparing setups: mean F1 for quality and mean cost per run for spend. This test is Anthropic's internal defect-search benchmark.